**`/rest/api/3/search/jql`**

`GET/POST /rest/api/3/search/jql` is the enhanced JQL search of the Jira Cloud REST API, where JQL is the query language used to search Jira issues. The `jira-api` skill in Anthropic's anthropics/claude-tag-plugins repository describes it as the only supported search. The older `GET/POST /rest/api/3/search` endpoint has been removed, and so has `/rest/api/3/search/id`. Both return `410 Gone` (CHANGE-2046), and callers must migrate to `/search/jql`.